Resuming a Claude Enterprise chat export where the previous run stopped takes one saved value. The Compliance API returns chats oldest first by the sort key (`order_by`, defaulting to `created_at`, with `id` as tiebreaker), so moving forward means moving toward newer chats. Each List chats page includes `first_id`, `last_id`, and `has_more`. The value to store is `last_id` from the last page, and the parameter that accepts it, between pages and between runs alike, is `after_id`.